Which marketing insights Claude can surface through this connector varies with three things on the user's side: the models, the experiments and the connected data sources. Before any of that matters, the user needs an account that already exists and access to a workspace that is populated. These are the stated requirements of the Lifesight connector for Claude, and both the account and the workspace are Lifesight's.